Claude Opus 5.5, model ID `claude-opus-5-5`, lists at $4.00 per million input tokens, $0.20 per million cache-read tokens, and $20.00 per million output tokens. Its cache-read price is 0.05x the input price, but that multiplier differs by model. In Python, the three prices can be written as constants:

```python
INPUT_PER_MTOK = 4.00  # Claude Opus 5.5
CACHE_READ_PER_MTOK = 0.20
OUTPUT_PER_MTOK = 20.00
```

All three values need changing to price another model.